A direct OAuth login is required before a Bling ERP account can be used from Claude through the Bling connector in the Claude marketplace. That connector, Bling MCP, states in its listing that this authentication respects existing user permissions and LGPD privacy standards. Also according to the listing, Bling stays the single source of truth for the account's ERP data.